**Q: I'd love to see tests run right after Claude Code changes a file. Does the claude-automation-recommender skill suggest anything for Jest or pytest, and what does it look for in the repo?**

It covers both, using PostToolUse hooks, which are commands that run automatically on that Claude Code event. The skill is part of the claude-code-setup plugin, and the goal in each case is immediate test feedback.

For Jest, it recommends a hook that runs related tests after an edit. It detects Jest from `jest.config.js` or `jest` in package.json, and test files from `__tests__/`, `*.test.ts` or `*.spec.ts`. For pytest, it recommends a hook that runs pytest on changed files. It detects pytest from `pytest.ini` or a `pyproject.toml` with pytest, and test files from `tests/` or `test_*.py`.